The Omni Analytics plugin for Claude, which lets users ask about their business through Omni's semantic model, lists 24 tools on its Claude marketplace page. The first four named are `askOmni`, `getData`, `runQuery` and `runSavedQuery`. Also among the 24 are `pickModel`, `pickTopic` and `listBranches`. The listing gives each tool by name only, without a description of its behavior.